"What is the smallest C# program that gets an answer from Claude?" asks a developer who plans a trivia-night question generator and wants proof of a working round trip before designing anything else.

With the Anthropic C# SDK, the program needs two imports, a client, a parameters object and one awaited call:

```csharp
using Anthropic;
using Anthropic.Models.Messages;

AnthropicClient client = new();

MessageCreateParams parameters = new()
{
    MaxTokens = 1024,
    Messages = [new UserMessageParam { Content = "Hello, Claude" }],
    Model = Model.ClaudeOpus5_6,
};

var message = await client.Messages.Create(parameters);
```

`AnthropicClient` is the object that talks to the Claude API. `MessageCreateParams` describes the request through three properties: `MaxTokens`, the `Messages` list holding a `UserMessageParam` with the prompt, and `Model`. Passing that object to `client.Messages.Create` sends the message. The client needs a credential, for example from the `ANTHROPIC_API_KEY` environment variable, or the API returns a 401 error. Replacing the greeting with a trivia prompt is the next step.